**Triage policy: which risk levels need a human?**

*I'm drafting on-call rules for risk detection results on self-hosted Claude Managed Agents. My plan is to auto-close anything that was blocked.*

Drop the auto-close rule, because both levels deserve review. Risk detection sets a session's level according to what the agent did and how far it got:

- **High risk:** the agent did something risky, found a way to do it, or attempted to.
- **Medium risk:** the agent tried to do something risky but was blocked.

The blocked attempts you want to close are the medium-risk sessions, and you should review those too. A block shows that the action was stopped, while the agent still tried it. High risk also doesn't require a completed act, since an attempt can qualify.